To have a short phrase such as "edit for clarity" make Claude apply rules you have already agreed on, stay in the chat where those rules were settled and name the phrase in your request. What you are asking Claude to make is a skill, written instructions it opens for matching jobs. Where Claude is unable to save one for you, request a step-by-step guide instead.